A fintech startup's config file has two blanks to fill for Claude Opus 5.6: the output limit for an autonomous coding agent, and the output limit for a market-analysis job that runs at `xhigh` effort, the second-highest level of the token-spending setting.

Each blank has a recommended number. For agentic coding, `max_tokens` should be 128,000, which is the maximum Claude Opus 5.6 allows. For other work at `xhigh` or `max` effort, such as the analysis job, 64,000 is the starting value. The limits are this large because thinking counts toward `max_tokens` on Claude Opus 5.6, even when its content isn't returned.

One more change goes with these numbers: requests with limits of this size should stream the response.